A connect token is needed, a setup token is not, and access to `api.anthropic.com` is not either. Those are the requirements of a Claude Enterprise MCP tunnel stack (the deployed tunnel software) when an Owner or Primary Owner adds the certificate authority (CA) in claude.ai. Having an Owner add a CA that you created is how an MCP tunnel works when it uses your own certificates.